A bike-share support bot lets Claude call a tool with a station name, and the backend looks that name up in a table by exact comparison. After a jump from Claude Haiku 3.5 to Claude Haiku 5.5, some lookups report "station not found" even though the logged name looks correct.

Printing the raw value shows the difference:

```text
expected: "Harbor Street"
received: "Harbor Street\n"
```

Code moving to Claude Haiku 5.5 from Claude Haiku 3.5 or earlier Haiku models should allow for trailing newlines if it matches tool call string parameters exactly. A tool call string parameter is a text value that the model supplies when it asks the application to run a tool. The developer strips trailing newlines from the value before comparing it. This item belongs to the extra steps for those older models, not to the Claude Haiku 4.5 list.